**Using anthropics/claude-plugins-community in Claude Code**

The README of anthropics/claude-plugins-community gives two commands for Claude Code. The first adds the repository as a plugin marketplace, and the second installs a chosen plugin from it:

```bash
claude plugin marketplace add anthropics/claude-plugins-community
claude plugin install <plugin-name>@claude-community
```

The repository is deprecated and will be archived and then deleted. Plugins installed from this marketplace may stop loading, and the README asks users to install them again from claude.ai/plugins.